# Hooks, Commands and Agents Compared as Readers of Plugin Settings

According to the plugin-settings skill in Anthropic's plugin-dev toolkit, a Claude Code plugin can hold user-configurable, per-project settings and state in `.claude/plugin-name.local.md` in the project root. The structured values sit in YAML frontmatter, the block between `---` lines at the top. Hooks, commands and agents can all read the file, and the skill shows a different mechanism for each.

| Component | Form in the skill's example | First action | How the settings are used |
|---|---|---|---|
| Hook | Bash script | Tests `if [[ ! -f "$STATE_FILE" ]]` | Exits or applies the values in script logic |
| Command | Markdown file with numbered steps | Checks whether the settings file exists | Reads it with the Read tool and applies the values to processing |
| Agent | Markdown instructions | Checks for the settings file | Adapts its behavior to the fields |

**Hooks** follow a fixed order. The script defines the state file path and runs `exit 0` at once when the file is missing, because the plugin is then unconfigured. It parses the frontmatter, runs `exit 0` again if `enabled` is not `"true"`, and only afterward uses the other settings. The full version is `examples/read-settings-hook.sh`.

**Commands** state the work as steps. The example command declares `allowed-tools: ["Read", "Bash"]`, looks for `.claude/my-plugin.local.md`, reads it, parses the YAML frontmatter, applies the settings to its processing logic and executes with the configured behavior.

**Agents** receive the requirement in their instructions. The example, `configured-agent`, is told to check for `.claude/my-plugin.local.md` and, if it is present, to parse the frontmatter. It then adapts to `enabled`, which says whether the plugin is active, to `mode`, which is strict, standard or lenient, and to additional configuration fields.